**Q: Before I write any real code, I'd like to see our spend limit increase requests from a terminal. What's a curl command that hits the Claude API for this?**

Put your API key in the `ANTHROPIC_API_KEY` environment variable and run:

```bash
curl https://api.anthropic.com/v1/organizations/spend_limit_increase_requests \
    -H 'anthropic-version: 2026-10-21' \
    -H "Authorization: Bearer $ANTHROPIC_API_KEY"
```

This sends a GET request to the List Spend Limit Increase Requests endpoint. The key travels as a bearer token in the `Authorization` header, which is in double quotes so that the shell expands the variable. With no query parameters, the defaults apply: a `limit` of 20 and requests of every status, newest first. Requests from people who are no longer members are left out.